**From about $1,350 to $470 a month on a retail agent benchmark**

At 10,000 conversations a month, agent token spend of roughly $1,350 USD shrank to $470 USD in Anthropic's tau2-bench retail measurement. Per task, including the simulated user's tokens, the cost went from $0.142 USD to $0.055 USD, down 61%, while the pass rate slipped from 76.0% to 74.3%, within a preset 2-point band. The move replaced Claude Opus 5 at default effort with Claude Sonnet 5 at `low` plus a cost-neutral prompt edit, and it was found by the first run of the Claude API skill's `hillclimb` search.